**Three checks against `allowed_inference_geos`**

`allowed_inference_geos` is the workspace list that every `inference_geo` pin in Claude Managed Agents is checked against. The pin is the value in an agent's `model` object that fixes which geography serves its model requests. The check runs at three stages:

1. When the agent is saved.
2. When a session is created from the agent.
3. On every turn that the session serves.

Passing at one stage does not exempt the pin from the later stages.